A customer success manager at a training company hears from a client whose staff hold ordinary Zoom Meetings. The client wants to know where the saved online copies of those calls are controlled, and the manager wants to point them to the right place.

The Zoom plugin, a partner-built Claude plugin in Anthropic's knowledge-work-plugins GitHub repository (`partner-built/zoom-plugin`), covers this in its Video SDK Linux note "Cloud Recording (Video SDK vs Meetings)". That note states that Meeting cloud recordings are managed via Meeting product settings and REST APIs. Because the client is using Zoom Meetings, the manager directs them to those two places. The note treats Video SDK sessions separately, since they have a different lifecycle, so the manager first confirms that the calls really are Meetings and not Video SDK sessions.